A museum's research staff use Claude to read collection catalogues online and draft exhibit text. Their administrator, Wen, wants the page reading to continue but sees no reason for Claude to execute commands that could contact those same sites.

For Chat in Claude Desktop on third-party (3P), Wen adds `"Bash"` to `disabledBuiltinTools`. Web fetch keeps working against the hosts in `allowedEgressHosts`, while commands in the advanced file analysis sandbox, the isolated local VM where Claude runs code on attachments, are turned off.

That entry removes more than Chat's sandbox commands. Claude also can't run commands with its shell tool in tasks or Code sessions, including tasks that users start from the home screen. If the museum's web developer relies on shell commands in Code, Wen could instead set `"Bash"` to `"ask"` in `builtinToolPolicy`, which makes Claude ask before each command in Chat, tasks and Code sessions.